A data engineer's Claude Managed Agents (CMA) sessions download large files into `/workspace`, and ten gibibytes is too little. A colleague proposes turning the per-session volume off altogether to save storage.

When `cma-dispatcher` runs on the direct path (`-claim-mode direct`, where it creates each Sandbox itself), two flags govern that directory. `-workspace-claim-size` sets the size of each session's `/workspace` claim and defaults to `10Gi`. `-workspace-storage-class` names the claim's StorageClass; left empty, the cluster default applies.

```sh
cma-dispatcher -claim-mode direct -workspace-claim-size 50Gi
```

The colleague's idea corresponds to a size of `0`, which backs `/workspace` with an emptyDir. A suspend discards that emptyDir, so the downloaded files would be gone when the sandbox resumed. Both flags apply to the direct path only.